**Is user profile ID validation the same everywhere Claude is offered?**

It varies by cloud platform. A user profile ID attributes a request to one of your end customers, and some platforms that offer Claude check that ID on every request. Don't assume the behavior you see on one platform carries over to another. Amazon Bedrock and Claude Models on Google Cloud (Google managed), for example, return a `400` for a malformed ID, yet a successful response from either doesn't prove the ID belongs to one of your user profiles. On Microsoft Foundry deployments hosted on Anthropic, an ID from your Claude API organization returns a `400` until the organization holding your Foundry resource is linked.